**Q: Does "no quality drop" mean a faster version is rejected if its eval score comes in even a hair lower on one run?**

Not necessarily. When optimizing a Claude application's latency, the "no drop" limit keeps only changes that score at least as well as the current setup on your project's eval, and it allows for normal run-to-run noise. A tiny difference within that noise isn't a drop. Every change that fits still gets tested; the limit decides which ones are kept. All of this depends on having an eval. Without one, quality can't be checked at all, and `/claude-api latency-optimize` labels its results "quality not checked" and treats changes as proposals.